**Budget spreadsheet question: do I need a separate line for the code Claude runs while filtering search results?**

*We plan to use `web_search_20260318` with `claude-opus-5-6`, and I know it executes code behind the scenes.*

No extra line is needed for that code. With `web_search_20260209` and later versions of the web search tool, dynamic filtering has Claude write and run code that keeps only relevant results, and the API provisions the code execution automatically. Code execution calls made this way carry no additional charges beyond the standard token costs, so tokens are what you account for in that step. The statement covers the code execution that filtering triggers. Filtering also reduces token use on search-heavy requests, because less irrelevant content reaches the context window.